A research team lead is deciding whether her analysts could use Claude for ownership, broker and company questions about Indonesian stocks, and she wants to see the actual tool names before approving a trial. The Claude marketplace page for the Invezgo connector lists them. Among the entries are `above-five-percent`, `above-one-percent`, `insider`, `free-float`, `broker-stalker`, `broker-stalker-list`, `candle-brokers`, `inventory-broker`, `intraday-inventory`, `flow-of-funds`, `footprint`, `financial`, `disclosure`, `calendar` and `information`. Several names echo data that the listing describes in words, such as owners above 1% and 5%, insider transactions, broker stalker, broker inventory, financial statements, IDX (Indonesia Stock Exchange) disclosures and the corporate action calendar. The listing states that all tools are read-only, and analysts put their questions in plain English or Bahasa Indonesia. An active ADVANCE, PRIME, MAX or ELITE Invezgo plan is required.